Workload Identity Federation, abbreviated WIF, gives GitHub Actions CI jobs short-lived credentials for the Claude API. Two tokens are involved. The first is an identity token that GitHub signs for the workflow run. The second is a short-lived Anthropic access token, which the workflow receives in exchange for the first. The job's calls to the Claude API carry the Anthropic access token, while the GitHub token is what gets traded in to obtain it.